A nonprofit's grants team already has an organization skill named `budget-summary` in claude.ai. A volunteer developer packages a skill with that name into the fundraising plugin, and each upload attempt is refused with a `409`, however long he waits between tries.

The response's error code is `skill_name_taken`. The Claude Enterprise Plugins API returns it from `POST /v1/organizations/plugins/{plugin_id}/versions` when the plugin is in the library marketplace and the new version adds a skill whose name belongs to an organization skill.

There are two fixes. He can rename the skill inside the plugin, for example to `grant-budget-summary`, and upload again. Alternatively, the organization skill can be removed in claude.ai if the plugin's skill is meant to replace it. Waiting helps only with a different `409`, the one without an `error_code`, which signals an operation still in progress.